**Q: I'm browsing Anthropic's knowledge-work-plugins repo on GitHub and found a file called seasonality.md under the inventory planner. What is it for?**

That file, `small-business/skills/inventory-planner/reference/seasonality.md` in `anthropics/knowledge-work-plugins`, is a reference for the inventory-planner skill in Anthropic's Small Business plugin. Its opening line states its scope: "When to adjust for the season, when to ask instead, and how to say which you did." In practice it gives Claude rules for three decisions: whether an inventory order should be scaled up or down for seasonal demand, whether to put that question to the business owner rather than calculate an answer, and how to make clear afterward whether the adjustment was computed or came from the owner.